`recalc.py` is a script from the `xlsx` skill that the dcf-model skill in Anthropic's anthropics/financial-services repository uses to check its discounted cash flow (DCF) workbooks. Using LibreOffice, the script recalculates all formulas in all sheets. It then scans every cell for seven Excel errors: #REF!, #DIV/0!, #VALUE!, #NAME?, #NULL!, #NUM! and #N/A.